Tomas marked a date on his calendar: the day he would have been a Member of the Model Context Protocol (MCP) project for six months. He told his team lead he would become a Maintainer that week.

That plan misreads SEP-2148, the MCP Contributor Ladder (created 2026-01-15, status Final), which defines the project's roles and how people advance between them. Its minimum timelines are floors, not targets. Reaching one makes a contributor eligible to be considered, and it gives no entitlement to the next role. For Tomas, six or more months as a Member is one line on the Maintainer nomination checklist. The others, including sustained high-quality contributions, demonstrated leadership, a sponsor and approval by Core Maintainers, still apply. The accurate message for his team lead is that consideration can begin on that date.